For `web_fetch`, the page-retrieval tool of Claude Managed Agents (beta), several locations never make a URL openable. A URL seen only in the system prompt does not count, and neither does one in the agent's configuration, even as an `allowed_domains` entry. The same is true of Claude's own output, output from `bash` or the other sandbox tools, MCP tool results, and files attached to a user message. When the agent has to fetch an address that has not yet appeared through an accepted source, put it in the text of a user message.